`ANTHROPIC_AUTH_TOKEN` holds a token and `ANTHROPIC_API_KEY` holds a key for the Anthropic SDK and the `ant` CLI. With both variables set, the key is what gets sent. That matters for the beta IP allowlist Admin API, where replacing a Claude Console organization's list requires an access token. Unset the key so that the token is used:

```bash
unset ANTHROPIC_API_KEY
```